**Q: What makes "Contextual BM25" contextual? Which text gets searched?**

Two texts per chunk get searched. Contextual BM25, in the Claude Cookbook contextual retrieval guide (September 13, 2024), applies BM25 keyword ranking to the raw chunk content and also to the contextual description that Claude generated earlier for that chunk. A keyword can therefore match in either the original text or the explanatory context. The guide's Python code does this with an Elasticsearch query over both fields:

```python
query={
    "multi_match": {
        "query": query,
        "fields": ["content", "contextualized_content"],
    }
},
```

The `content` field holds the original chunk, and `contextualized_content` holds the generated description.